**I lead a team using Claude Code, and we've built a few internal plugins. What's the cleanest way to get them to everyone?**

Set up a private marketplace. In Claude Code, a marketplace is a shared source that plugins resolve through, and for a team, adding one once is the better approach. The command is:

```
/plugin marketplace add your-org/claude-plugins
```

You can call the marketplace whatever you want. After it has been added, later installs resolve through it, so discovery, version tracking and updates happen in one place rather than being scattered across everyone's laptop. Since plugins run code with the user's privileges, add marketplaces only from sources you truly trust.